**Q: Walk me through it, please. How do I turn a small trial into a projected bill for the full eval of my Claude app?**

**A:** There are three steps. Run a pilot, which is a small measured run of the eval, once the eval's owner has approved paid calls. Read the `usage` it reports. Then multiply up to the size of the full set: a 5-case pilot for a 100-case eval scales by 20. The pilot is the basis for the projection, and a survey of historical logs is not a substitute for it. Check the pilot's numbers before multiplying, because an empty `usage` almost always indicates a runner bug instead of a measurement.